A support tools developer wants to look up a single row by a customer-supplied number without pasting that number into the SQL text. In the Amazon Redshift Data API, as the redshift plugin in Anthropic's claude-tag-plugins repository documents it, the action for this is `ExecuteStatement`. It takes the connection fields, a `Sql` string, optional `Parameters` given as name/value pairs, and a `StatementName` of at most 500 characters. The SQL refers to each parameter as `:name`:

```json
{
  "ClusterIdentifier": "my-cluster", "Database": "dev", "DbUser": "me",
  "Sql": "SELECT * FROM t WHERE id = :id",
  "Parameters": [{"name": "id", "value": "42"}],
  "StatementName": "lookup-t"
}
```

The response carries a statement `Id`. It includes `ClusterIdentifier` for a provisioned cluster or `WorkgroupName` for Serverless, and only the one she connected with comes back, so her code should not expect both.